**Same company, same Claude account: why would our fraud check reach more customers than our coding assistant?**

They sit on opposite sides of the promptable classification. In the coding assistant, people ask for anything and get the code Claude writes, so instructions and output are both open-ended and the offering is promptable. In the fraud check, people make a purchase and see "approved" or "declined." Both sides are limited, which makes it non-promptable.

With Enterprise Frontier Safeguards (EFS) on Claude Platform, the coding assistant could serve only eligible end customers, meaning those of your own customers who are eligible for EFS. The fraud check could serve others too. There, eligibility is required only of end customers who store their own safety data and review their own Safety Cases.